Thirty days for a substantive response, plus a possible 60 more if notice is given: those are the figures for an individual's personal data request under either GDPR or UK GDPR. Neither regulation is shown with a fixed deadline for first acknowledging the request, although doing so promptly is named as best practice. The timeline comes from a table in the compliance-check skill of Anthropic's Legal Productivity Plugin, which does not provide legal advice and notes that regulatory requirements change frequently.